**Q: A colleague told me the Claude Agent SDK began as something Anthropic's engineers built for themselves, and that its use as a general agent framework wasn't the plan. Is that accurate?**

According to the Claude Agent SDK cookbook README, yes. It says the SDK was originally an internal tool built by Anthropic engineers to accelerate development workflows, and that its public release revealed unexpected potential. The README describes the SDK as having "inadvertently become an effective agent-building framework". The explanation it gives is architectural: a design meant to handle the complexity of software development proved remarkably well suited to creating general-purpose agents.